An end-to-end feature development workflow in Claude Code is available as the feature-dev skill, which comes in the official plugin also named feature-dev. Creating automation rules calls for a different skill: writing-rules, which helps write hookify rules and belongs to the official hookify plugin. The claude-automation-recommender skills reference in the claude-code-setup plugin lists both pairings among the skills available from official plugins.